A front-end developer named Tomás is asked to give an accounting team a browser chat where they attach spreadsheets, ask questions, and reopen old conversations. He wonders where the chat history should live.

In the `assistant-ui/` quickstart, one of the Claude Managed Agents projects in Anthropic's claude-quickstarts repository, the history lives in the sessions, the server-side sessions of the agent that Anthropic runs. The app is a spreadsheet analyst in a chat built entirely from assistant-ui primitives, and sessions serve as both the thread list and the only state. The sidebar is `sessions.list`. Opening an old chat replays that session's event log through one pure reducer. Files attached in the composer upload to the Files API and mount into the sandbox before the message is sent. Tomás needs no third-party credentials to run it.